A volunteer who maintains the website for a community choir has set up a server to receive Zoom notifications. Zoom has sent a setup message with a random-looking token in it, and she is unsure what her server should send back.

The partner-built Zoom plugin in the anthropics/knowledge-work-plugins repository spells out the reply for webhook URL validation. The endpoint takes `payload.plainToken` from Zoom's request, computes an HMAC-SHA256 of it (a SHA-256 hash keyed with a secret) using the webhook secret token as the key, and encodes the result as hex. It then responds with JSON holding two fields: the original `plainToken` and the hash, named `encryptedToken`.

```javascript
const hashForValidation = crypto
  .createHmac('sha256', WEBHOOK_SECRET_TOKEN)
  .update(payload.plainToken)
  .digest('hex');

return res.json({
  plainToken: payload.plainToken,
  encryptedToken: hashForValidation
});
```

She returns `plainToken` unchanged and puts only the hash in `encryptedToken`.